**The skill-creator skill: what it is and where to find it**

The skill-creator skill is itself a skill, one that helps users build and iterate on other skills for Claude. Anthropic's Complete Guide to Building Skills for Claude says it is available in Claude.ai via the plugin directory, or as a download for Claude Code. A user invokes it with a prompt such as:

```
Use the skill-creator skill to help me build a skill for [your use case]
```